**Decision guide: which scope form is listed for a Zoom video or virtual agent endpoint?**

Zoom's granular OAuth scopes appear as plain strings, as strings ending in `:admin` and, for some products, as strings ending in `:master`. This guide covers two products as they are listed in the scope reference of the partner-built Zoom plugin's oauth skill (anthropics/knowledge-work-plugins).

**If the endpoint belongs to Zoom Video Management,** both a plain scope and an `:admin` variant are listed, whether it sits under Channels, Permissions, Playlists, Videos or files. The prefix is always `video_mgmt:`. For instance, List all videos shows `video_mgmt:read:list_videos` and `video_mgmt:read:list_videos:admin`, and Upload file for video management shows `video_mgmt:write:file` and `video_mgmt:write:file:admin`.

**If it belongs to Zoom Virtual Agent (ZVA),** the prefix is `zva:`, and the answer depends on which of the two groups, Knowledge Management or Report, holds the endpoint.

- For a sync endpoint in Knowledge Management, only the admin form appears. Get sync is `zva:read:km_kb:admin`. Create sync request is `zva:update:km_kb:admin`, with the verb `update` and not `write`.
- For a Report endpoint, the scope is an admin-only read scope. Get ZVA engagements uses `zva:read:list_engagements:admin`, Get ZVA query details uses `zva:read:list_queries:admin`, Get ZVA Surveys uses `zva:read:list_surveys:admin`, Get ZVA variable details uses `zva:read:list_variables:admin`, and Get ZVA transcripts uses `zva:read:list_transcripts:admin`.
- For an article endpoint in Knowledge Management, plain and `:admin` forms are both listed.

**If the plan calls for a `:master` scope,** neither product has one in the reference. That variant is absent from every `video_mgmt:` entry and every `zva:` entry.